Beautiful.ai MCP, the Beautiful.ai connector found in the Claude marketplace, provides seven retrieval tools, all prefixed with `get_`:

```
get_context
get_presentation
get_presentation_links
get_presentation_theme
get_slide
get_slide_examples
get_team_slide_template
```

They are listed among the tools of this connector, which builds and edits presentations with the user in the chat.